# How to open, reopen, and hide the third-party inference settings in Claude Desktop

These steps cover Developer Mode and the in-app configuration window for Claude Desktop on 3P (third-party inference).

**Open the window for the first time**

1. Find the menus: the menu bar on macOS, or the application menu ☰ in the top-left of the sign-in screen on Windows and Linux.
2. Choose **Help → Troubleshooting → Enable Developer Mode**.
3. Choose **Developer → Configure Third-Party Inference…**.

**Return to it later**

Once Claude Desktop has started on a configuration that you applied, you have two routes back:

- Click **Setup** in the account menu at the bottom of the sidebar. That entry is absent when the configuration comes from a managed profile or a bootstrap server.
- Use **Developer → Configure Third-Party Inference…** again. If the **Developer** menu has disappeared, repeat **Help → Troubleshooting → Enable Developer Mode**, after which Developer Mode stays on.

A configuration that sets `developerModeEnabled` to `false` closes the second route, because both the **Enable Developer Mode** item and the **Developer** menu stop appearing.

**Turn Developer mode off**

1. Choose **Developer → Open Developer Config File**.
2. In the file that opens, find this setting:

   ```
   "allowDevTools": true
   ```

   Change it to the following, or delete the file:

   ```
   "allowDevTools": false
   ```

3. Save the file.
4. Quit Claude Desktop and reopen it. The **Developer** menu no longer shows on that launch.